**Q: Our Claude Agent SDK service runs in Kubernetes. I'd love to turn on telemetry without touching application code, since we call `query()` in a dozen places. Possible?**

It is, and it's the recommended approach for production deployments. Telemetry in the Claude Agent SDK is configured through environment variables such as `CLAUDE_CODE_ENABLE_TELEMETRY=1` and `OTEL_METRICS_EXPORTER=otlp`. Set them in the process environment before your application starts. Your Kubernetes manifest works, and so do a Dockerfile, a shell profile, or an orchestrator.

The SDK runs the Claude Code CLI as a child process, which inherits your application's environment by default. Every `query()` call therefore picks up the variables automatically with no code change, and you can leave out `options.env` entirely.